**How many quizzes are in the Bedrock course on Claude Academy, and do I get anything at the end?**

"Claude with Amazon Bedrock" has 8 quizzes. Seven of them belong to individual topics: working with the API, prompt evaluations, prompt engineering, tool use, Retrieval Augmented Generation, features of Claude and the Model Context Protocol. The eighth is the final assessment quiz, which comes after the Agents part. Agents has no topic quiz of its own, which is why seven topic quizzes plus the final make eight. As for what comes at the end, the course has a completion badge.